**Q: Which tasks should a humanitarian organization try AI on first, and how do you keep staff from giving up on it?**

Nayid Orozco, who runs the Claude deployment at the humanitarian organization Prosper Global, advises picking tasks that are high volume or carry a high cognitive load, because the value shows up fastest there. For anything that affects a person's safety or dignity, Orozco says to keep a human in the loop. On adoption, the recommendation is to invest early in training and shared prompts. Orozco's reasoning, given to Anthropic, is that "the difference between people who love the tool and people who bounce off it is almost always whether someone showed them how to use it well."